**Which npm packages a TypeScript MCP chatbot client installs**

To call Claude, speak to Model Context Protocol (MCP) servers and read a `.env` file, the client in the TypeScript MCP tutorial (SDK 2.0.0 or higher) needs three packages: `@anthropic-ai/sdk`, `@modelcontextprotocol/client` and `dotenv`. Two more, `@types/node` and `typescript`, go in as dev dependencies through the `-D` flag. In Windows PowerShell the steps look like this:

```powershell
md mcp-client-typescript
cd mcp-client-typescript
npm init -y
npm install @anthropic-ai/sdk @modelcontextprotocol/client dotenv
npm install -D @types/node typescript
new-item index.ts
```

The last line becomes `touch index.ts` on macOS and Linux, producing the same source file.